**Getting the latest CMake for a Zoom Video SDK for Linux build**

Four commands bring in the latest CMake from Kitware's APT repository. The first downloads Kitware's key, passes it through `gpg --dearmor` and writes it to `/etc/apt/trusted.gpg.d/kitware.gpg`. The second adds the `focal main` repository, and the last two update apt and install the package.

```bash
wget -O - https://apt.kitware.com/keys/kitware-archive-latest.asc | gpg --dearmor - | sudo tee /etc/apt/trusted.gpg.d/kitware.gpg
sudo apt-add-repository 'deb https://apt.kitware.com/ubuntu/ focal main'
sudo apt update
sudo apt install -y cmake
```

The partner-built Zoom plugin for Claude prescribes this sequence in its Video SDK for Linux troubleshooting guide for the error "CMake version too old".